Binary and float metrics use different cell formats in the hillclimb eval report. A rep is one repetition of an eval case, and for a binary metric with `reps > 1` the cell shows the rep-level pass rate: two passes out of three reps display as `67% (2/3)`. A float metric displays as `mean ± sd` instead, that is, the mean followed by the standard deviation.